Storyboard artists at an animation studio asked for a dropdown that swaps the "director" model guiding their fast scene-writing model, even in the middle of a session. The developer considers it a harmless setting, since the scene-writing model stays the same.

The director is the advisor in the advisor tool (Messages API, beta, header `advisor-tool-2026-03-01`), and its ID lives in the `model` field of the tool definition. Changing it therefore edits the request's `tools`. In Python, with a `claude-sonnet-5` executor:

```python
before = [{"type": "advisor_20260301", "name": "advisor", "model": "claude-opus-4-8"}]
after = [{"type": "advisor_20260301", "name": "advisor", "model": "claude-opus-5-6"}]
```

Such an edit needs care when the conversation contains thinking blocks, so the developer should read the advisor tool's guidance on multi-turn conversations before shipping the dropdown. This particular swap also moves from plaintext `advisor_result` to encrypted `advisor_redacted_result`, so the app must handle both.